An analyst covering a consumer app has user counts, spending per person and loyalty figures scattered across separate slides. A client asks to see the health of the business in one view.

The report template in Anthropic's initiating-coverage skill (equity-research plugin, anthropics/financial-services repository) answers with Chart 7, the Key Operating Metrics Dashboard. It is a multi-panel chart showing 3-4 key metrics, drawn from these:

- Customer count or user growth
- ARPU (Average Revenue Per User) or ACV (Annual Contract Value)
- Customer cohort retention or net revenue retention
- LTV/CAC (lifetime value to customer acquisition cost), magic number or another unit economic metric

Each line offers alternatives, so the analyst picks what fits the business. For the app, she might choose user growth, ARPU, cohort retention and LTV/CAC, placing each in its own panel of the one chart.